**Our repos are on GitLab. Does Claude Code show merge request status anywhere?**

It does, in the footer and the statusline, as of Claude Code 2.1.234. The badge reads MR !N, where N is the merge request number, and it has draft, pending and green states. Two conditions apply: the repository needs a GitLab remote, and the glab CLI, GitLab's command-line tool, has to be authenticated.

One version earlier, Claude Code 2.1.233 had brought GitLab merge request URL support to the `--worktree` flag and to the `claude agents` view. In that view, merge requests (MRs) are displayed as `!N`.